Turning on page fetching, blocking `ads.example.com` and capping fetched text at 50000 tokens takes one JSON object in Claude Managed Agents:

```json
{
  "type": "web_fetch",
  "name": "web_fetch",
  "enabled": true,
  "blocked_domains": ["ads.example.com"],
  "max_content_tokens": 50000
}
```

The tool appears in both `type` and `name`, and its settings are written alongside `enabled`. This object is an element of the prebuilt toolset's list of per-tool overrides. The enclosing shape is `{"type": "agent_toolset_20260401", "default_config": {"permission_policy": {"type": "auto"}}, "configs": [...]}`, and the object belongs in `configs`.